The Helm value `gateway.drainSeconds` controls the wait that a tunnel client in the Claude Enterprise MCP tunnel stack allows for open calls to finish once it is stopping. Its default is 60 seconds, and the highest permitted setting is 300. This example in `values.yaml` doubles the default, and the line belongs under the existing `gateway` key.

```yaml
gateway:
  drainSeconds: 120
```